`rate_limits.device_authorization` and `rate_limits.device_verify` are the two sign-in limits of the Claude apps gateway, and both count per client IP address. By default, `device_authorization` allows each address 30 sign-in starts every 10 minutes, and `device_verify` allows 10 code submissions in the same period. These defaults suit a small team. Written out in `gateway.yaml` form, they are:

```yaml
rate_limits:
  device_authorization: { max: 30, window_seconds: 600 }
  device_verify: { max: 10, window_seconds: 600 }
```